At a regional museum, a developer wants Claude to enter object records into a collections program that has only a desktop interface. The museum reaches Claude through Amazon Bedrock, and her first draft names Claude Sonnet 4.6 out of habit.

The computer use tool fits the job, since it gives Claude screenshots plus mouse and keyboard control. Her model choice has to change. On Amazon Bedrock, the tool is available through the Messages API for Claude Fable 5.1, Mythos 5.1, Fable 5, Mythos 5, Opus 5.5, Opus 5, Opus 4.8, Sonnet 5.5, Sonnet 5 and Haiku 5.5. Beta support there covers two models, Claude Opus 4.7 and Claude Haiku 4.5, and each needs a beta header.

Claude Sonnet 4.6 is in neither group, so she can pick Claude Sonnet 5.5 or Claude Sonnet 5. Amazon Bedrock (bedrock-runtime) is a separate listing with different models.